A subagent's tool call can reach an MCP gateway with a signed agent identity token that names no caller. In self-hosted Claude Managed Agents the same can happen with a tool listing's token and with all tokens of a session created by the server API key, and these are examples rather than a complete list. A receiver enforcing a caller-dependent rule should refuse a tool call in that state. The missing claim is `actor_sub`, which single sign-on can add to identify the session's creator.